Something in Rafael's setup is making Claude Code feel sluggish, and he suspects one of the automation scripts he wired in last month. He wants to switch them all off for an afternoon instead of deleting them one at a time.

The setting `disableAllHooks` turns off Claude Code's hooks in one step. It can go in any settings file (user, project, local, or managed), so Rafael can put it in `.claude/settings.local.json` while he investigates.

The name understates its reach. The same key also turns off a custom status line and a custom `@` file suggestion command, all at once. Rafael's status line shows his current branch, and it stops too while the key is in effect. That affects his diagnosis: if the slowdown disappears, the cause could be a hook, the status line, or the file suggestion command.